**Q: On phones I sized my MCP App carousel so that exactly one card fills the row, with the button at the top. Does that match what Anthropic recommends for Claude?**

Two changes would bring it in line. An inline carousel shows items side by side in the Claude conversation, and on mobile its cards are optimized for horizontal swipe. Anthropic's MCP App design guidelines say to design for thumb reach by keeping primary actions in the lower portion of each card, so move your button down. They also say to let the next card peek into view, which signals to the user that the row scrolls. Narrow your cards enough that part of the following one is visible at the edge.